A label that people can read, such as "Order #1234 inquiry", can be given to an existing Claude Managed Agents session. The text may run from 1 up to 500 characters, null is also an accepted value, and the field can be left out of the request entirely. In the beta Update Session endpoint, `POST /v1/sessions/{session_id}`, this label is the `title` body parameter.